The fix had already landed on the project's default branch, so Amara, an open-source maintainer, tried to clear away the finished task. Claude Code refused with `has commits that are not pushed anywhere`, although nothing was at risk of being lost.

She was deleting a background session from agent view (`claude agents`, research preview), and that session had a git worktree, a separate checkout holding its commits. Claude Code v2.1.248 let this delete succeed when two conditions both hold: the worktree's commits are already on the local copy of the `origin` remote's default branch, and the main checkout has that branch checked out. Before that release, the delete was refused even in that case.

On v2.1.248 or later, Amara confirms that her local default branch contains the commits, checks that branch out in her main checkout, and deletes the session again.